**Standard and Premium seats on Claude Enterprise**

Standard and Premium are legacy seat types that belong to the older seat-based Claude Enterprise plans. Anthropic no longer makes them available for new Enterprise contracts. An Enterprise organization has them only if it was provisioned with these seats before the transition to usage-based billing, the model in which usage is charged separately from the seat fee.